**Reading the ID of a removed Claude Tag domain entry**

After a script removes an allow or block entry from a Claude Tag Bundle, it can log which entry is gone by reading the ID that comes back. C# and Go code finds it in `BundleDomainID`, PHP code in `bundleDomainID`, and Java code in `bundleDomainId`; the API's own field name is `bundle_domain_id`. The request that does the removal is `DELETE /domains/{domain_id}`, placed after `https://api.anthropic.com/v1/organizations/claude_tag/bundles/{bundle_id}` in the Enterprise-only, beta Claude Tag API.